**One OAuth app for product and connector**

An OAuth app in the Claude Console should serve both a developer's product and its connector when the developer offers signing in with Claude (beta). The reason is the identifier called `sub`: every app assigns a person a different one. With a second app for the connector, the same person can end up holding two accounts with the developer.